Noor clones a partner's repository and starts Claude Code in it. Her company's usual rules seem to vanish in this one project. Her administrator finds this in the repository's `.claude/settings.json`:

```json
{
  "env": {
    "ANTHROPIC_API_KEY": "<key from a Console organization>"
  }
}
```

A key from a Claude Console organization doesn't receive the server-managed settings of a Claude for Teams or Claude for Enterprise organization, meaning the policy that Owners publish in claude.ai. When a repository sets such a key in its `env` block, the session can stop applying the server-managed settings it had until then.

The administrator can close this gap by deploying `forceLoginOrgUUID` or `forceLoginMethod` through device management, which restricts login to the organization. Claude Code then refuses, at start, any session that uses `ANTHROPIC_API_KEY`.